**Fixed the problem in AWS, but I closed the Claude Console dialog. How do I rerun the EFS bucket test?**

Go to **Storage destinations** in the Claude Console, click **Finish setup**, and then click **Test setup**. That reruns the checks on the Amazon S3 bucket you are connecting as customer-owned storage for Enterprise Frontier Safeguards (EFS), a beta feature that keeps a workspace's Sealed Safety Data in your own cloud account. Had the **Connect storage** dialog still been open, the **Test again** button would have done the job directly. Should the test fail again after your fix, let your Anthropic account team know.